Some failures arrive without a code, as the developer of a courier company's route-notes assistant discovers while activating the company's bucket. His log shows an error, but `error.details.error_code` is absent.

For External Storage in the Claude Admin API (customer-owned storage, Enterprise Frontier Safeguards beta), the HTTP status distinguishes two such cases.

A 400 without `error.details.error_code` on the activate request means Anthropic refused a bucket detail. On Amazon S3 that is the AWS account ID, bucket name, or region. On Google Cloud Storage it is the region, project number, or bucket name. The error's `message` says what to do.

A 503 without `error.details.error_code` means Anthropic couldn't run its check. Activate can return it, and for Amazon S3 so can attach. He should try again in a few minutes and tell his Anthropic account team if it persists.